A developer who wants to experiment with an agent's setup before writing a program can do that work visually. Claude Managed Agents (beta) lets the creating, configuring and testing happen on screen, with each adjustment tried interactively, and leaves code for the later step of running the finished agent with the API. The place for this visual work is the agent builder in the Claude Console, which is also in beta.